**No person typed it, yet tool output goes in a user message**

Output from a calendar API or any other developer-run tool is produced by code, but in a Claude Messages API request it is placed in a message with the `user` role. So that Claude sees the complete conversation, the request also resends Claude's prior reply as an `assistant` message before it; that is the reply in which the `tool_use` block asked for the call. In the Python SDK, passing `response.content` as that message's content does the job. The block that holds the output within the user message has the type `tool_result`.